**Cache read on Claude Fable 5.1 shows $0.25 against $10 input. Typo? I remember 10%.**

The figure is correct. The price of reading from the prompt cache is a share of the model's base input price, and that share depends on the model:

- **2.5%:** Claude Fable 5.1, Claude Fable 5.2, Claude Mythos 5.1 and Claude Mythos 5.2
- **5%:** Claude Opus 5.5, Claude Opus 5.6, Claude Sonnet 5.5 and Claude Sonnet 5.6
- **10%:** the rate otherwise

For Claude Fable 5.1, 2.5% of $10 is $0.25 per million tokens. On Claude Sonnet 5.6, whose base input price is $2 per million tokens, 5% comes to $0.10. The 10% you remember still exists, but it doesn't apply to the eight models named above.